The back-office helper at a comic-book shop routes easy shell chores to `claude-opus-4-6` and harder ones to `claude-opus-5-6`. Its author hard-coded one constant for tool overhead, and her input-token estimates match only one of the two routes.

On the Claude API, the bash tool definition (`bash_20250124`) adds a fixed number of input tokens to a request, and that number depends on the model:

| Model | Added input tokens |
| --- | --- |
| Claude 4.6 and earlier models | 244 |
| Claude 4.7 and later models | 325 |
| Claude Mythos Preview | 325 |

Her estimator needs a lookup by model: 244 for `claude-opus-4-6` and 325 for `claude-opus-5-6`, a gap of 81 tokens. These figures cover the definition alone. The per-model tool use system prompt, which applies whenever any tool is present, is counted on top.